During code review at a used-book marketplace, a teammate flags a line in the catalog-enrichment job: "Are we really allowing $2,500 per run?" The author meant $25.

The author's number is right. This is the `budget` field of a Claude Managed Agents (beta) CreateSession body:

```json
"budget": {
  "type": "limit",
  "max_list_cost": { "amount": "2500", "currency": "USD" }
}
```

`amount` is an integer string counted in cents, so `"2500"` is $25.00, and `"500"` would be $5. Shortening it to `"25"` would set a limit of 25 cents. `USD` is the only currency.

The budget is an optional hard cap on the session's list-priced spend. It has to be set when the session is created: a session update can change or remove it later, but can never add one to a session that started without it.